**Five risk questions about a vendor**

Is the vendor financially stable? What is its posture on security and compliance? Would the buyer depend on this one supplier, which is known as concentration risk? How tightly does the contract lock the buyer in, and on what terms can it exit? What provisions exist for business continuity and disaster recovery? These five areas make up the risk assessment of `/vendor-review`, the vendor evaluation skill in Anthropic's Operations plugin (anthropics/knowledge-work-plugins).